**Why does Update Session Resource list three return types?**

*The response can be a file or memory store object, so I figure I can rotate tokens on those too. Right?*

That doesn't follow. The Claude API's Update Session Resource endpoint (`POST /v1/sessions/{session_id}/resources/{resource_id}`, Managed Agents beta) does have three return types: `BetaManagedAgentsGitHubRepositoryResource`, `BetaManagedAgentsFileResource` and `BetaManagedAgentsMemoryStoreResource`. The return types describe the objects in the response, and they don't widen what the request can do. The endpoint's only body parameter is `authorization_token`, and currently only `github_repository` resources support rotating that token. If you are writing typed response handling, those three names are the set to cover; the example response for a token rotation has `type` set to `github_repository`.